# How to set up a bootstrap server for Claude Desktop

A bootstrap server is a self-hosted HTTPS endpoint that gives each Claude Desktop user their managed configuration. Setup takes five steps.

1. **Pick an authentication mode.** Decide how the app will authenticate to your server and complete the steps for that mode.
2. **Host the endpoint.** It must be HTTPS, and it must both authenticate and authorize every caller.
3. **Return JSON.** Send back the caller's configuration and list every key you want in force. Any key that the server is allowed to set but leaves out counts as unset; the app does not fall back to the value in your mobile device management (MDM) profile.
4. **Place the bootstrap keys on each device.** These keys tell the app where your server is.
   - *With MDM:* deploy a profile that sets `bootstrapUrl`. Add `bootstrapOidc` if you use a separate identity provider.
   - *Without MDM:* distribute a small JSON file holding the same keys. Each user loads it through **Developer → Configure Third-Party Inference… → Import configuration**. Imported keys can be edited or deleted by the user, so on its own this method cannot hold a device to your server's configuration.
5. **Test.** Launch Claude Desktop on a test device and sign in if prompted.

One more setting matters for MDM-managed devices. Even when the profile carries the bootstrap keys, a user who signs in to any organization that uses the Enterprise Admin Console can switch the device over to that organization's configuration, after which the app no longer contacts your server. Block this by restricting the device to Claude Desktop on 3P (the third-party deployment mode) within the profile itself.